**Q: Would clearing a customer's mark be a sensible cleanup when their `data_retention_exemption` feature won't turn on? The program status itself looks fine.**

Keep the mark. For a marked end customer on zero data retention (ZDR) on Claude Platform, if `programs.efs.status` is `active` but the `data_retention_exemption` feature stays `inactive` for more than a few minutes, the action is to stop ZDR: move their requests for models under your ZDR terms to 30-day retention. Don't remove the mark in this case. ZDR and Enterprise Frontier Safeguards (EFS) use the same mark, and removing it ends the customer's EFS approval.